**Q: Grouped cost by `workspace_id` on our Claude Enterprise org and every row says null. Shouldn't the default workspace have an ID?**

In this report it depends on the organization type. On the beta Get Cost By Dimension endpoint (`GET /v1/organizations/analytics/cost`), `group.workspace_id` is the tagged ID of the workspace where usage occurred, and that includes the default workspace of a Claude Platform organization. A Claude Enterprise organization's default workspace is its only workspace, and usage there reads null.

A separate dimension, `group.user_profile_id`, gives the user profile the usage was attributed to as a tagged `uprof_` ID, with null for usage that named no profile. Each of the two fields is populated only when you include it in `group_by[]`.